The Code Modernization Playbook, a guide from Anthropic, defines code modernization as thoughtfully transforming how business logic "lives and breathes" in an organization's infrastructure. The guide says the goal is not to throw away decades of refined business logic, a step it calls "wasteful and risky." It sets this definition against "lift-and-shift" migrations, which in its account promise quick wins but really just relocate problems, and do so at a "not insubstantial cost."